**Checking a balance after a declined Claude payment**

A customer who doesn't know how much is available in their account should ask their bank directly, which is what Anthropic recommends after a card is declined on a Claude purchase. The figure to compare against is the whole amount of the purchase. If the payment method cannot cover that total, insufficient funds may be the factor behind the decline.